An inventory-software vendor sells to retailers who each prefer a different cloud. Its stock checker lets Claude query many warehouses from a single script, and the vendor needs to know where that design can be deployed.

This design is programmatic tool calling: Claude writes code that calls the vendor's tools inside a code execution container. It is available, with stable status, through the Messages API on four platforms:

- Claude API
- Claude Platform on AWS
- Claude Models on Google Cloud (Anthropic managed)
- Microsoft Foundry (hosted on Anthropic)

Each deployment needs the code execution tool at version `code_execution_20260120` or later. The supported models differ slightly between platforms, so the vendor picks one listed on all four, such as Claude Opus 5.6, Claude Sonnet 5.6 or Claude Haiku 5.5.